The manager of a sequencing core has a dozen single-cell datasets from different labs, and she wants them all cleaned the same ordinary way without writing custom code. The single-cell-rna-qc skill from Anthropic's Bio-Research plugin recommends its complete pipeline, `scripts/qc_analysis.py`, in four situations. One is standard quality control with adjustable thresholds in which all cells are filtered the same way. The others are batch processing of multiple datasets, quick exploratory analysis, and cases where the user wants the "just works" solution. Her dozen datasets match both the batch case and the standard case. The command for each file looks like this:

```bash
python3 scripts/qc_analysis.py input.h5ad
```

The condition to notice is uniform filtering. Thresholds can be adjusted, but different thresholds for different subsets of cells belong to the skill's modular approach instead.